**Wrong PowerShell window, or a 32-bit edition of Windows?**

The error "Claude Code does not support 32-bit Windows" has two possible sources. Either you installed from `Windows PowerShell (x86)`, a 32-bit process, or Windows itself is 32-bit, which Claude Code doesn't support. One check in the window that showed the error separates them:

```powershell
[Environment]::Is64BitOperatingSystem
```

An answer of `False` confirms a 32-bit edition. With `True`, the window was the problem, so close it, start the `Windows PowerShell` entry that has no x86 suffix, and rerun the installer:

```powershell
irm https://claude.ai/install.ps1 | iex
```